Swapping the model ID from `claude-opus-4-8` to `claude-fable-5-2` doesn't settle how the moved traffic gets its capacity. One feature that works with Claude Opus 4.8 is unavailable for Claude Fable 5.2: Priority Tier. If your organization committed to it, treat capacity for Claude Fable 5.2 as a separate plan and make it part of the migration.